**Q: My MCP client declares `"elicitation": {}` and I thought that was all it needed. Did SEP-1036 change this?**

Yes. An empty `"elicitation": {}` with no mode is how clients declared the capability previously. Model Context Protocol proposal SEP-1036 (created 2025-07-22, status Final) lists a breaking change: clients must specify which elicitation modes they support. A client that handles both form mode (structured, in-band data collection) and URL mode (sending the user to a URL in the browser) declares:

```json
{
  "capabilities": {
    "elicitation": {
      "form": {},
      "url": {}
    }
  }
}
```

Under the proposal's migration path, a client MAY initially support only form mode. SEP-1036 is kept as a historical record of the accepted design, so confirm the rule against the current MCP specification.